**Do I need a separate request or conversation for each tool? I assumed Claude could only be given one at a time, so I've been planning three different calls.**

One array is enough. In the Python project from Claude Academy's "Claude with Amazon Bedrock" course, the `run_conversation` function hands all of the tool schemas to its `chat` function together. A schema is the JSON description of a tool's parameters and their types.

```python
tools=[
    get_current_datetime_schema,
    add_duration_to_datetime_schema,
    set_reminder_schema
]
```

With all three listed, a single user request can lead to calls to several of them. Listing the schemas is only half of the setup, though. Your routing function, `run_tool` in the course, also needs a branch for each tool name, or it raises an unknown-tool exception.